**Recovery from a server error, dropped connection or stall mid-stream**

A response can be cut off partway through streaming when the server errors, the connection drops or the stream stalls. Claude Code 2.1.246 (August 25, 2026) started resuming such a response on its own instead of finishing with an error. The change covered the non-interactive kinds of session: those launched with the `-p` flag, those run through the SDK, and cloud sessions.